**Worked example: marketing copy with orchestrator-workers**

The Claude Cookbook orchestrator-workers recipe (December 19, 2024, Python) builds a system that accepts a product description request and returns several coordinated variations of marketing copy, each optimized for a different audience. One model, set by `MODEL = "claude-sonnet-5-5"`, fills every role; the recipe selects it as fast and capable for both orchestrator and workers.

Suppose the request is to describe a new water bottle, with a target audience passed as context.

**Phase one, analysis and planning.** The orchestrator LLM reads the request and the context, analyzes what types of marketing copy would be valuable, and writes subtask descriptions in XML. One subtask might look like this:

```xml
<task>
<type>technical</type>
<description>Precise copy that focuses on materials and features.</description>
</task>
```

These descriptions are generated dynamically, so a different product could produce a different list.

**Phase two, execution.** A worker LLM is called for each subtask. The worker handling the task above is given three things: the original water bottle request, its own type (`technical`) and description, and the audience context. Holding the original task alongside its particular instructions gives the worker better context. The system then returns the results from all workers together.

Marketing copy suits this pattern because it meets the conditions for using it. The job calls for several distinct approaches, the best approaches depend on the product being described, and the person asking may want to compare styles or strategies side by side.